Why can't the coding assistant find the release-notes routine that the production app already uses? A developer at a bike-share operator asks this after uploading a folder of instructions through the Claude API and then opening Claude Code, where it is missing.

That folder is a custom Agent Skill, a directory with a `SKILL.md` file and any bundled files. Custom Skills do not sync across surfaces. One uploaded to the Claude API is unavailable in Claude Code and on claude.ai, and one added on either of those is unavailable through the API.

She has to upload and manage the Skill separately on each surface where it is needed. Because the bike-share team uses more than one surface, it must also build its own synchronization process to keep the copies consistent, working from source files kept in Git.